**What `.stop_reason` reveals after a Claude Fable 5.2 call**

`stop_reason` is a top-level field of a Claude Messages API response, and on `claude-fable-5-2` it is where a safety decline is reported. If the model's safety classifiers decline the request, the field holds `"refusal"` while the HTTP status remains 200. Client code therefore has to read the field from the JSON body, since the status code looks the same for an answered request and a declined one.

```bash
# $response holds the JSON body returned by curl
echo "$response" | jq -r '.stop_reason'
```